Scrolling through a ski resort's rental inventory table is slow, so the developer of a Python fleet-tracking agent on `claude-haiku-5-5` plans to let Claude run scripts in the page. The browser's container currently has unrestricted internet access.

The member for this is `javascript_exec` in the Claude SDK browser toolset, a beta feature of the Python and TypeScript SDKs. Its danger is what can leave the page: a script can send the page's content to any address the browser can reach. A URL policy doesn't cover that, since it checks only the URL in a `navigate` call.

Egress rules come first. Allow outbound connections only to the hosts the task needs, and leave the member off until that is true. Then enable it with `configs={"javascript_exec": {"enabled": True}}` and pass a `confirm` callable, without which the constructor raises a configuration error.